# Design Note: A Tool-Running Background Worker in Go

**Purpose.** The worker answers shipping questions by letting Claude call internal lookup functions, or tools, through the Claude API. It is built on the Anthropic Go SDK.

**Credentials.** The worker runs under a service account key scoped to the organization. Keys of that kind, like organization-scoped personal keys, require the workspace ID in the `anthropic-workspace-id` request header, so the workspace ID is part of the worker's configuration.

**Cancellation.** Each job owns a `context.Context`. Because `client.Messages.New` takes a context as its first argument, the job's context is passed to every call in the loop. Client settings are functional options from `github.com/anthropics/anthropic-sdk-go/v2/option`.

**Schemas.** Tool inputs are Go structs, reflected with `github.com/invopop/jsonschema` using `jsonschema.Reflector{AllowAdditionalProperties: false, DoNotReference: true}`. The reflected `schema.Properties` and `schema.Required` are copied into the `Properties` and `Required` fields of `anthropic.ToolInputSchemaParam`. Authors describe fields with the `jsonschema_description` struct tag.

**Control flow.** One job may need several rounds. `runTools` is the worker's own function: it executes each `anthropic.ToolUseBlock` in the content and returns a `[]anthropic.ContentBlockParamUnion`.

```go
for {
	message, err := client.Messages.New(ctx, anthropic.MessageNewParams{
		Model:     anthropic.ModelClaudeOpus5_6,
		MaxTokens: 1024,
		Messages:  messages,
		Tools:     tools,
	})
	if err != nil {
		return err
	}
	messages = append(messages, message.ToParam())

	toolResults := runTools(message)
	if len(toolResults) == 0 {
		break
	}
	messages = append(messages, anthropic.NewUserMessage(toolResults...))
}
```

**Termination.** The job finishes on the first response that yields no tool results. Otherwise all results from a round return together in one user message, and the loop calls the API again.